**Questions and answers: the Remove button under Import history in Claude Desktop on 3P**

*What is it for?* In Claude Desktop on third-party (3P), **Settings > Import & export** lists earlier imports under **Import history**. If many imported sessions lack files that the export omitted, clicking **Remove** on the new device replaces deleting them one at a time. You then import a new export file.

*Can I reverse it?* No. Choose a date range for the new export that includes every session worth keeping, since anything outside the new file doesn't come back.

*What does it delete?* All sessions from that import along with whatever you added to them, the projects the import made, and the designs and slide decks it brought, your changes included.

*What survives?* The folders of deleted projects stay on the computer, and sessions you started in those projects stay in the app. Scheduled tasks stay, as does other imported data such as memory that belongs to no project.

*Do scheduled tasks keep their project?* A scheduled task in the Claude tab whose project was removed has no project afterward, and the new import doesn't change that.

*What about a project where I started a session?* Claude Desktop 20.24353.0 or later keeps that project. In earlier versions, the session you started no longer belongs to a project.

*Are project memory notes safe?* In 20.24353.0 or later, they are deleted with the project, and notes that the new file doesn't contain are lost. Earlier versions leave them on the computer without displaying them, and your administrator can restore them.